**Q: The summary prompt asks Claude to analyze in `<think>` tags first. Do I store that part too, and how do I size what's left?**

Drop it. In the traditional compaction example of the Claude Cookbook recipe "Session memory compaction" (Python, `claude-sonnet-4-6`), `<think>` blocks are stripped because session memory doesn't need them. The recipe's own helper `remove_thinking_blocks()` uses a regular expression and returns the cleaned text plus the removed text:

```python
self.summary, removed_text = remove_thinking_blocks(
    response.content[0].text
)
approximate_summary_tokens = response.usage.output_tokens - round(
    len(removed_text) / 4
)
```

To size the summary, the code takes the response's `output_tokens` and subtracts the removed text's character count divided by 4. Treat that number as a rough estimate.